CONNECTORS.md, the connector guide for Anthropic's Claude for Legal plugins, ends its criteria for a good legal MCP (Model Context Protocol) connector with failure behavior. It asks for rate limits and errors that degrade gracefully. The plugins have a fallback for the case where a connector isn't responding, and in the guide's words, "a clean error is better than a timeout."